**Q: If I edit the `env` block in settings.json mid-session, do I need to restart Claude Code? I've always restarted to be safe.**

Often you don't. When you save the settings file, a running Claude Code session applies new and changed values from the `env` block to its environment.

Two cases still call for a relaunch. First, a feature that reads its variables once at startup, such as OpenTelemetry monitoring, holds on to its startup values until you relaunch. Second, deleting an entry from the file does not unset that variable in the running session. The removal takes effect the next time you launch `claude`. So adding or changing an ordinary value needs only a save, while removals and startup-only features need a restart.